**Organization-level rate limits in the Claude API**

Claude API rate limits are set at the organization level. They are defined by usage tiers, which are levels that each come with different spend and rate limits. The limits are currently measured in requests per minute (RPM), input tokens per minute (ITPM) and output tokens per minute (OTPM), and an organization's tier determines which values apply to it.